A head of product makes dozens of calls a month and cannot write up all of them, so she wants to know which deserve a lasting record. The stakeholder-update skill in Anthropic's product-management plugin recommends an Architecture Decision Record (ADR), a written account of an important decision kept for future reference, in five cases. Strategic product decisions qualify, such as which market segment to target or which platform to support. So do significant technical decisions, including architecture choices, vendor selection and build vs buy. Controversial decisions where people disagreed get an ADR so that the rationale is preserved. Decisions that constrain future options, such as choosing a technology or signing a partnership, belong on the list too. The last case is any decision that people are expected to question later, whose context should be captured while it is fresh.